**Checking model coverage before changing who pays**

A video game studio sells a dialogue-writing tool to other studios. Quick barks for background characters use `claude-haiku-4-5-20251001`, and long story scenes use `claude-sonnet-5-5`. Several client studios have asked to put this usage on their own Claude accounts, and the lead developer fears that only one of the two models would allow it.

Linked billing fits, and the choice of model doesn't restrict it. The feature lets a customer link their Claude organization to an OAuth app, after which the app decides per request who pays. On the Claude API it is available through the Messages API for all models.

Its status is beta on every model. Claude Platform OAuth, which Linked billing belongs to, is prerelease software: endpoints, parameters and behavior can change, and it might not be suitable for production use. Requests that send `billing_policy` need the `user-profiles-billing-2026-10-01` beta header.